The `safeguards` field sits at the top level of the request body that Claude Desktop sends through an LLM gateway for Auto mode checks, the model provider's review of Claude's actions. Its contents can change from one Claude Desktop version to another. For that reason, the gateway should accept unknown keys anywhere inside `safeguards` and pass them through.